**I just talked through our whole quarterly plan with Claude. Can it turn the chat into a presentation, and will I need another app to show it?**

Claude Slides fits this job. Among the named kinds of Claude artifacts, it is the one best for a deck built from your conversation, so the planning discussion you already had can become the material for the slides. Once the deck exists, you can edit it slide by slide, and you can present it from inside Claude, which means no separate presentation app is needed to show it. To get one, say in your request that you want Claude Slides, or describe the presentation and let Claude pick the kind of artifact.